The agent that Omar is building for his catering company's event planners keeps giving unfocused answers. His response so far has been to swap parts: he comments out one group of tools, enables another, attaches a helper agent, then removes it. His instructions to the agent are still the three sentences he wrote at the start.

Omar is working in the Freeform breakout, the build-your-own exercise in Anthropic's agent-sdk-workshop repository, and its advice points elsewhere: iterate on the prompt more than on the components. Components are the tool categories and sub-agents selected in `config.py`. In most cases that selection stabilizes quickly, and the real work is prompt tuning.

He leaves his components alone, adds one paragraph to the system prompt in `config.py`, and runs `./workshop breakout freeform` from the repo root again. He repeats that cycle paragraph by paragraph.